**Testing whether a support bot really reads its policies**

Keyword matching and careful reading can be told apart with the right customer question. One generated in the Claude Cookbook's synthetic test data notebook, configured for `claude-sonnet-5-5`, asks for a refund on a clearance blender whose motor smells of burning, and also asks who pays for return shipping. It follows a rule from the plan Claude wrote: the answer should require details from multiple policy sections, and the case should carry a complication such as a sale purchase or a late return. That rule appears in the plan's entry for the template's `QUESTION` variable.